Session volumes and the database draw on one shared Docker disk in a Docker Compose deployment of self-hosted Claude Managed Agents. When that disk has no room left, the symptom a client can see is a `529` error on requests that write data. The same status can also come from a server under load, so measure the disk first, with a command such as `df -h` on Linux. Retry the failed request if space is available.